Before changing anything on a Windows machine where `claude` is not recognized, find out whether the native Claude Code executable exists at all. The native installer writes it to `.local\bin\claude.exe` under your user profile, and PowerShell can answer the question with one word:

```powershell
Test-Path "$env:USERPROFILE\.local\bin\claude.exe"
```

Seeing `False` rules out a native install but not an npm or WinGet copy, so run the Claude Code installer only if you haven't used one of those routes. Seeing `True` confirms that the file is on disk.